On demand mode, an option of Claude's Tool access setting, works well for most tasks because Claude searches for the most relevant connectors (connected services) based on the request. There is an exception for connectors that need to be available every time. For those, the user should choose the Always available mode or set that connector's access individually. These modes are available for all users on Claude, Cowork, Claude Desktop, and Claude Mobile (iOS and Android).